Marta runs a small ceramics shop and has a folder of photos that she took herself. She doesn't want new pictures invented for her. She wants the existing ones made ready to publish, and she would like to do that in Claude.

ZSky is a plugin built for this stage of the work. It is listed on the Claude marketplace at claude.com/marketplace/plugins/zsky, and its listing describes the purpose as "Finish the images you already have, in Claude." Finishing here covers tasks such as thumbnails with headlines, matched ad sets, product cutouts on backdrops, exact sizes and file conversion. Marta's starting point is the marketplace listing, and her raw material is the set of image files that she supplies to ZSky.